**Q: We run Claude Code with `DISABLE_TELEMETRY` set, but we'd like to collect the "How is Claude doing?" ratings in our own monitoring. Possible?**

It is. Set `CLAUDE_CODE_ENABLE_FEEDBACK_SURVEY_FOR_OTEL` to `1`, and Claude Code routes that session quality survey to your configured OpenTelemetry (OTEL) collector. Ratings go out only as OTEL events, and Anthropic receives no survey data in this mode. The variable works only when nonessential traffic to Anthropic is blocked, meaning `CLAUDE_CODE_DISABLE_NONESSENTIAL_TRAFFIC`, `DISABLE_TELEMETRY`, or `DO_NOT_TRACK` is set; without one of them it does nothing. Two controls outrank it: `CLAUDE_CODE_DISABLE_FEEDBACK_SURVEY` and your organization's product feedback policy.

```bash
export DISABLE_TELEMETRY=1
export CLAUDE_CODE_ENABLE_FEEDBACK_SURVEY_FOR_OTEL=1
```